Last week a freelance translator sent a client a link to a finished manuscript, and now he wants to know whether anyone opened it and whether the link should stay active. Because he shared it from Voltn, the European file sharing and collaboration platform, the Voltn connector for Claude can answer. With it, a user can see who viewed or downloaded a share, check the full activity of a file or folder, and look at its version history. Links are not fixed once sent: they can be extended or revoked at any time. The translator can ask Claude who downloaded the manuscript, then either extend the link if the client still needs it or revoke it if the job is closed.